An employment counsel keeps every offer letter and severance agreement in Box and is tired of copying text into a chat window. Setup of the employment-legal plugin, from Anthropic's claude-for-legal repository, shows Box as not connected.

The plugin's cold-start-interview skill tells Claude to explain how to connect any connector that shows as not connected, and Box is its worked example. The steps depend on the product:

- In Claude Cowork: Settings → Connectors → Add → Box → sign in.
- In Claude Code: add the Box MCP to your config, or add it via `/mcp`.

The step is optional. The plugin works without Box, in which case she pastes documents instead of having them pulled. Connecting it makes document pulls automatic, which removes the copying she wanted to avoid.